After a memory spike on a Linux analytics host, Omar notices something odd. The host stops Claude after 60 minutes with nobody connected, yet one Claude process has kept working well past the hour, while the others vanished almost at once.

The explanation lies in how Claude Desktop SSH remote sessions enforce the time limit. The remote server, Claude Desktop's process on the host, is what ends the Claude Code engines at the limit. A remote server that is killed outright, for example when the host runs out of memory, applies no limit from then on. An idle engine under it exits within seconds, and an engine in the middle of a turn (Claude's work until it finishes responding) runs until that turn ends. Omar can wait for the turn to finish or end the engine's process on the host.